A podcast-production tool has a script that scans a mailbox for failure notices from Anthropic and opens a ticket for each one. It is brittle, and the developer would like a programmatic signal when a network client's key or storage stops working.

The company offers Enterprise Frontier Safeguards (EFS), and on Claude Platform it can subscribe to two kinds of events for this purpose. Encryption key events relate to keys, and customer-owned storage events relate to buckets. They add a channel beside Anthropic's email, which usually goes to the platform's organization and shouldn't be counted on alone.

After learning of a failure, the company tells the client that holds the key or bucket, who fixes it in their cloud account. Serving EFS through a platform brings no special recovery path: recovery works as it does for any failed key or failed bucket.